The Console's Webhooks page, reached through **Manage -> Webhooks**, is the only place to register an endpoint for Claude Managed Agents webhooks. Rotation of an endpoint's signing secret, the key used to verify deliveries, is supported from that same page. No programmatic endpoint-management API exists yet, so registration is done in the Console rather than from code.